**Annotated trace: when does a code execution result reach the client?**

Claude's code execution tool runs on Anthropic's servers, so a call and its result are separate blocks that can arrive at different moments. The trace below comes from a Messages API request with `"stream": true`.

```sse
event: content_block_start
data: {"type": "content_block_start", "index": 1, "content_block": {"type": "server_tool_use", "id": "srvtoolu_xyz789", "name": "bash_code_execution"}}

event: content_block_delta
data: {"type": "content_block_delta", "index": 1, "delta": {"type": "input_json_delta", "partial_json": "{\"command\": \"python analyze.py\"}"}}

event: content_block_start
data: {"type": "content_block_start", "index": 2, "content_block": {"type": "bash_code_execution_tool_result", "tool_use_id": "srvtoolu_xyz789", "content": {"type": "bash_code_execution_result", "stdout": "   A  B  C\n0  1  2  3\n1  4  5  6", "stderr": "", "return_code": 0, "content": []}}}
```

**Event one** announces the call. It opens a `server_tool_use` block and names the sub-tool, here `bash_code_execution`, the part of the tool that runs shell commands.

**Event two** delivers the input. Deltas of type `input_json_delta` carry it as partial JSON in the `partial_json` field.

**The gap** before the third event is the time the command takes to run.

**Event three** is the entire result. Unlike the input, it is not split into deltas: one `content_block_start` holds `stdout`, `stderr`, `return_code` and `content` together. Its `tool_use_id` repeats the call's `id`, `srvtoolu_xyz789`, which ties the output to the command.

One situation changes this timing. If Claude calls a client tool (a tool that the application defines and executes itself) alongside code execution, the API returns the code execution call with no result. The application has to send back `tool_result` blocks for its client tools first, and the code execution result then appears in a later response.